**Exit code 2 in Claude Code hooks**

Exit code 2 is how a Claude Code hook says "stop, don't do this." What it accomplishes varies by hook event. Some events stand for actions that can still be blocked, like a tool call that hasn't run yet. Others describe something that already happened or can't be prevented, so nothing is blocked. If the hook also sets `continue: false` in its JSON output, the outcome can differ from the event's usual exit 2 behavior.